**Q: I've written plenty of IAM policies. Am I right that the Claude for Microsoft 365 Install plugin has something similar for switching individual Office add-in features on or off?**

You are right. The plugin's `/access-policies` command builds the `access_policies` value, which its Claude marketplace listing calls "the granular, IAM-shaped way to allow or deny add-in features." The add-in in question is the Claude Office add-in, for which the plugin provisions direct cloud access. Watch the spelling of the two names, since they differ: the command is written with a hyphen, `/access-policies`, while the value it produces is written with an underscore, `access_policies`.